**Automatic plugin updates in local Code sessions**

Automatic plugin updates came to local Code sessions in third-party (3P) deployments with Claude Desktop v7.37095.0 (2026-11-24). Plugins update from marketplaces that have auto-update on in Claude Code. Updated hooks and MCP servers run from the next session without asking. A withdrawn plugin can be removed along with its saved data. Entries in `allowedPluginMarketplaces` aren't affected.